Ines runs platform operations for a travel startup. One of her service accounts has an explicitly recorded membership in the default workspace, and she wants to delete it, expecting the account to leave that workspace altogether.

The outcome is different. In the Claude API, the Remove Workspace From Service Account endpoint, `DELETE /v1/organizations/service_accounts/{service_account_id}/workspaces/{workspace_id}`, deletes the explicit default-workspace row, and the service account then reverts to the implicit `workspace_user` membership. It remains a member of the default workspace instead of being fully removed.

Sending the request a second time does not finish the job either. At that point only the implicit membership is left, and a DELETE against it returns 200 as a no-op while the membership persists. Ines makes the call with an OAuth access token that has the `org:admin` scope, as Admin API keys are not accepted.